**Sequence of the legal-builder-hub setup interview, up to the allowlist**

The `cold-start-interview` skill in the `legal-builder-hub` plugin (GitHub: anthropics/claude-for-legal) moves through these stages before its five practice questions.

1. **Opening.** It offers to help find and install community legal skills built by other lawyers and asks what kind of lawyer the user is.
2. **Role.** Part 0 begins with who will use the plugin. A non-lawyer without regular attorney access is directed to a regulator's referral service as the fastest route to a lawyer: the state bar in the US, the SRA/Bar Standards Board in England & Wales, or the Law Society in Scotland, NI, Ireland, Canada and Australia. Law school clinics and SCORE mentors are suggested for small businesses, and legal aid organizations for individuals.
3. **Connectors.** Part 0's second question checks what is connected. The plugin can use Slack for new-skill and update notifications but does not need it. Browse, install, QA and update run on file access alone, and without Slack, update notices wait for the next `/legal-builder-hub:registry-browser` or `/legal-builder-hub:auto-updater` run.
4. **Existing source lists.** The user is asked whether they already watch certain registries or keep an allowlist or blocklist, and may paste it, give a file path, or say "no" for the default. From an uploaded file the skill extracts registry URLs and list entries and confirms what it found.
5. **Deployment context.** The skill asks how installed skills will be used.
6. **Writing the file.** The policy goes into `~/.claude/plugins/config/claude-for-legal/legal-builder-hub/allowlist.yaml`, with a summary in the profile. The file matters because `/legal-builder-hub:skill-installer` consults it, not CLAUDE.md; an answer kept only in the profile would leave an empty allowlist and a silent fallback to permissive.